**Q: Comments arrive in several languages. One Claude moderation setup, or one per language?**

You don't need separate models per language. Claude's multilingual capabilities allow it to classify user-generated content in various languages without separate models or extensive translation processes, which streamlines moderation for a global customer base.

The per-language assumption comes from the alternatives. Traditional machine learning approaches typically require a separate model, or an extensive translation process, for each supported language. Human moderation requires hiring a workforce that is fluent in each language you support. Wanting multilingual support without maintaining separate models is one of the key indicators for using Claude for content moderation instead of those approaches.